**True or false: five beliefs about alert email in self-hosted Claude Managed Agents**

Risk detection is the feature of a self-hosted Claude Managed Agents server that emails alerts through an SMTP server you supply. Test each statement below.

*"An alert goes out only when an agent is paused."* False. A pause by risk detection is one trigger. The other is a daily check that finds new high-risk sessions. Either one needs a release that includes risk detection, and every server has to be upgraded to it first.

*"Any reachable SMTP server will do."* False. It has to offer STARTTLS, which upgrades the connection to an encrypted one, and its certificate has to be one that the Managed Agents server trusts. A certificate from your own certificate authority qualifies once you set up that trust. The connection must be direct and uses port 587 unless `mail.port` names another. Setting `465` stops the server from starting.

*"Each recipient gets a separate, private message."* False. Every email goes to all addresses in `mail.recipients`, and each person sees who else received it. Links in the message lead to the `console.url` address, for example `https://cma.example.com`.

*"Pasting a second `console` section into the settings file is harmless."* False. With two `console` sections the server doesn't start, so add `url` to the one that exists. Kubernetes has a quieter version of the problem: Helm keeps the last of two same-named blocks and reports no error, which is why the settings belong under `config` in the existing `server` block.

*"The quickstart's mock sign-in provider changes which file I edit."* True. With that provider, the email settings go in `compose.config.oidc.yaml`.